**Q: My agent has no `bash`, so it can't check the clock from a shell. Does that mean its workflow run has no way to know what day it is?**

There is a way. In Claude Managed Agents (beta), the agents in a dynamic workflow run don't know the date and time, but today the workflow itself can read the clock. That works even when the agent has no `bash`. Because the agent writes the workflow from its system prompt, add this line there:

```text
Take the current time inside the workflow and give the date and time to every agent.
```

Keep two cautions in mind. The clock reading is in UTC. This is also current behavior that the API doesn't promise.